After several rounds of rewriting, Tomasz's blurb for his log-triage skill has turned into a long paragraph. Each round added another situation in which the agent should reach for the skill, and another in which it should not. He has pasted the best-scoring version into his skill file and wonders whether anything still needs checking.

The length does. The Agent Skills specification sets a hard limit of 1024 characters on the `description` field in `SKILL.md` frontmatter, the text that agents use to decide whether to load a skill. Descriptions tend to grow during optimization, so verifying that the final text is under 1024 characters is part of applying the result. Tomasz counts the characters before moving on. If the text runs over, he shortens it; a few sentences to a short paragraph is usually the right size.